Validate Plugin Marketplace Archive, a Claude Plugins API endpoint for Claude Enterprise organizations without HIPAA readiness enabled, treats plugin sources outside the uploaded marketplace by host. Those on GitHub are fetched anonymously, so a private one is reported as not found or as needing a GitHub sign-in. Those on any other host are not fetched during validation. For them, the report notes that the check will happen when the marketplace actually synchronizes.